**Anatomy of the `setPublisherModelConfig` request used in EFS setup**

One Google Cloud request appears just before a platform enrolls a project in Enterprise Frontier Safeguards (EFS, in beta; Preview on Google Cloud). It switches off Google's data retention and data sharing for a single Claude model. Both have to be off in every project linked to the Anthropic organization, since otherwise Anthropic can retain that project's requests outside the platform's own bucket.

```bash
curl "https://HOST/v1beta1/projects/PROJECT_ID/locations/LOCATION/publishers/anthropic/models/MODEL:setPublisherModelConfig" \
  -H "Authorization: Bearer $(gcloud auth print-access-token)" \
  -H "content-type: application/json" \
  -d '{
    "publisherModelConfig": {
      "claudeFeatureConfig": {"advancedAiEnabled": false},
      "dataSharingEnabledProvider": "MODEL_PROVIDER_UNSPECIFIED"
    },
    "updateMask": "claudeFeatureConfig.advancedAiEnabled,dataSharingEnabledProvider"
  }'
```

*The URL* holds four placeholders. `HOST` and `LOCATION` describe the endpoint being changed, for example `aiplatform.us.rep.googleapis.com` with `us`. `PROJECT_ID` and `MODEL` pick the project and the model. Because the URL names one of each, the request is sent again for every project, model and endpoint where either setting is on.

*The headers* carry a Google access token printed by gcloud and mark the body as JSON.

*The body* holds the new values inside `publisherModelConfig`: the boolean `false` for `advancedAiEnabled`, nested in `claudeFeatureConfig`, and the string `"MODEL_PROVIDER_UNSPECIFIED"` for `dataSharingEnabledProvider`. Next to that object, `updateMask` lists both field paths in one comma-separated string.

Two groups should not simply run it. Platforms whose projects are new can skip the request, as a new project begins with both settings off. Organizations that use the Cyber Verification Program ask their Anthropic account team before altering either setting.